A backend engineer named Tobias wants a slow web service reviewed in stages: a broad look first, then a closer pass on the database layer, then a write-up for his team lead. He wants all three steps in one script, with each step building on the one before.

Claude Code does this with `claude -p`, its non-interactive mode, and the `--continue` flag. The opening request has no extra flag. Each later request adds `--continue`, which sends the prompt into the most recent conversation.

```bash
# First request
claude -p "Review this codebase for performance issues"

# Continue the most recent conversation
claude -p "Now focus on the database queries" --continue
claude -p "Generate a summary of all issues found" --continue
```

All three prompts belong to one conversation. If Tobias were running several conversations, he would capture a session ID and use `--resume` to target the right one.